**Q: Where do my uploads and Claude's outputs end up in a redesigned Claude project?**

They are collected in the project's library. Redesigned Claude projects, which Anthropic launched in beta in Claude Code on September 17, 2026, include a library that gathers two kinds of material: the files you add and the artifacts Claude produces. It exists alongside the project's shared memory. Anthropic gives two benefits for the library. Relevant materials become easier to find, and it becomes easier for new work in the project to build on past efforts.